**`allowed_callers` on Claude's web search tool**

`allowed_callers`, set to `["direct"]` on the tool definition, turns off dynamic filtering for web search in the Claude Messages API:

```json
"allowed_callers": ["direct"]
```

The setting matters for `web_search_20260209` and later versions, which use dynamic filtering by default. That filtering relies on code execution, so it is ineligible for Legacy zero data retention (ZDR), Enterprise Frontier Safeguards ZDR (beta) and HIPAA readiness. With the setting in place, those web search versions are eligible for all three arrangements.